**Delivering Claude Code organization policy from the admin console**

When an organization wants its Claude Code policy to come from the admin console, the feature to use is server-managed settings. The admin console is the delivery point for that policy. By comparison, setup that is committed to a repository and runs in local and cloud sessions belongs to a different Claude Code feature, SessionStart hooks.